`claude_insights_report_triggered` is an activity type in the Claude Compliance API feed, which is read with `GET /v1/compliance/activities`. It is recorded when a Smart Report is triggered, either by an organization admin or by a delegate, meaning a member the organization allowed to run reports on a limited scope. A Smart Report is an aggregate analysis of the organization's usage over a date range. It can optionally be scoped to one or more directory groups, to a directory attribute's values, or to product surfaces. The activity always includes `report_id`, for example "insr_01HX...".